**Putting `claude-haiku-5-5` to work in a run led by `claude-opus-5-6` (Python)**

To mix models in a Claude Managed Agents workflow run (beta; the background execution of a program coordinating many agents), create the second-model agent first and reference it. Agents that the workflow defines itself, called inline agents, take the session agent's model, so the route is the `predefined_agents` list of `workflows`:

```python
reader = client.beta.agents.create(
    name="reader",
    model="claude-haiku-5-5",
    tools=[{"type": "agent_toolset_20260401"}],
)

lead_agent = client.beta.agents.create(
    name="lead",
    model="claude-opus-5-6",
    tools=[{"type": "agent_toolset_20260401"}],
    multiagent={
        "type": "multiagent_20261001",
        "workflows": {
            "type": "enabled",
            "predefined_agents": [{"type": "agent", "id": reader.id}],
        },
    },
)
```

This `multiagent` type isn't available on Amazon Bedrock.